**Is there an official walkthrough for hooking Claude up to a document collection?**

Yes. Anthropic published a Claude Cookbook guide titled "Retrieval augmented generation" on July 2, 2024. Retrieval Augmented Generation (RAG) is the technique of letting Claude draw on a knowledge base to answer domain-specific questions, and the guide demonstrates how to build a RAG system with Claude and then optimize it. For its example knowledge base, it uses the Claude Documentation itself. The guide covers a basic pipeline, an evaluation suite, and two improvements called summary indexing and re-ranking.